**Session idle timeout maximum in Claude for Government**

**Session idle timeout** is a Claude for Government setting that a tenant administrator can set. Release 2026.11.17.1 raised its longest allowed value from 96 hours to 28 days, which is 40,320 minutes. The change also reached existing configurations: a value above 96 hours that had already been saved began to take effect, up to the 28-day maximum.